CLAUDE.md files and output styles stay unlocked under the HIPAA settings example in the anthropics/claude-code repository, and Claude Code keeps loading bundled skills, built-in agents, and the hooks of plugins force-enabled by managed settings. Apart from those, the example has skills, agents, plugins, hooks, permission rules and MCP servers come from managed settings. Nine keys do this: `strictPluginOnlyCustomization`, `strictKnownMarketplaces`, `disableSideloadFlags`, `allowManagedPermissionRulesOnly`, `allowManagedHooksOnly`, `allowedHttpHookUrls`, `allowManagedMcpServersOnly`, `allowedMcpServers` and `deniedMcpServers`.